An allow entry changes how Claude Tag traffic to its hosts is handled, beyond simply permitting it. Agent Proxy, which enforces a Bundle's domain entries, decrypts requests to those hosts, and that breaks client certificates and certificate pinning, so tools depending on either can fail. For some Anthropic and GitHub hosts, `ghcr.io` being one, the proxy also strips an `Authorization` header that Claude set itself. Weigh these effects before adding the entry through the Claude Tag API, which is in beta and offered only to Claude Enterprise organizations.